An engineering director at a logistics company has let her developers use AI only for writing code, and she wonders where else it could help. One reference point comes from Ramp. In an Office Hours conversation with Boris Cherny, creator of Claude Code at Anthropic, Ramp CTO Rahul Sengottuvelu said Ramp had implemented agents at "pretty much every part of our business, but especially in the engineering lifecycle."

He listed the stages of building and shipping software: coming up with ideas, figuring out where the bugs are, getting notified of problems in logs and systems, writing the code, reviewing it, and sometimes checking after deployment how it is doing in production. Ramp tried to build systems along that whole stack, he said, and also looked at it through the lens of security, trying to find bugs and other issues. The director can compare her own stages against that list.